# Three sign-in patterns in the Claude for M365 add-ins

Claude for M365, the set of Claude add-ins for Excel, PowerPoint, Word and Outlook, handles authentication in three ways, and each treats `pivot.claude.ai` differently.

**Paste-back redirects.** Google sign-in for Vertex AI and MCP connector authorization finish with a browser redirect. That redirect can't point at localhost. Microsoft 365 hosts the add-in in a sandboxed browser frame, where no local web server exists to catch a loopback request, and the tab used for sign-in can't reach the frame's storage. A registered HTTPS URL is required instead. The callback page at `pivot.claude.ai` joins the two contexts by showing a code that the user pastes into the add-in.

**Device authorization.** A Claude account sign-in follows the OAuth 2.0 device authorization grant, RFC 8628, and involves no redirect. The add-in asks `claude.ai` for a one-time code, displays it in the task pane, and waits while the user approves at `claude.ai` in the browser. It then collects access and refresh tokens straight from the `claude.ai` token endpoint. Nothing is pasted, and no code or token crosses `pivot.claude.ai` during sign-in.

**Microsoft consent and brokering.** The Microsoft Graph consent link goes through Microsoft's admin-consent endpoint. Its return trip to `pivot.claude.ai/auth/callback` holds an `admin_consent` boolean and the `tenant` ID, never a token or authorization code, and the page shows only a confirmation. The Graph token arrives separately through Nested App Authentication, in which the Office host hands it directly to the add-in on the user's machine. The Microsoft Authentication Library (MSAL) caches it in browser local storage, but holds new copies only in memory while a member is signed in to Claude for Outlook with an organization that manages the add-in from the Enterprise Admin Console. Calls go directly to `graph.microsoft.com`, and no Anthropic endpoint receives the token.